Omar runs Claude administration for a hotel group that has accumulated many bundles. He has been opening them one after another, hunting for the one that contains the link to the group's authorization server.

A single column answers this. The link is a federated connection in Claude Tag, through which Claude proves its identity to the group's systems with a short-lived signed token. Each such connection also appears as a connector on the **Claude's connectors** tab under **Claude's access** at `claude.ai/admin-settings/claude-tag`. Omar searches the tab by name or host, looks at the connector's **Access from** table, and reads the **Set by** column, which names the bundle that holds the connection.

With that name, he can open the bundle from the **Bundles** tab to add places under **Where it applies**, or to delete the connection under **What's in it**.